A company that wants to ship a new Claude model to its own users at public launch needs to know beforehand where the model excels, where it fails and whether it is ready. According to Anthropic's February 9, 2026 article on Claude Opus 4.6 testing, a small group of customers answers those questions by running real workloads on pre-production research models. They receive those models days ahead of the rest of the world, in what the article calls the early access period.